**Q: Our Claude agent runs on message threads, and we stream. Anything thread-specific to handle when structured output fails to match its schema?**

Two things. First, a response that stops with `schema_enforcement_failed` (the stop reason that models later than Claude 5.5 can give for a schema mismatch) can stay in the thread. Since you want that response out of the conversation, start a new thread that doesn't include it.

Second, the stream may not finish normally. If it has already sent part of a strict tool call when enforcement fails, a stream on a message thread ends with an `error` event. A handler that only reads the stop reason from `message_delta` can miss that case, so handle the `error` event too.